**Ads by Markifact: One Plugin for Many Ad Platforms**

Ads by Markifact is a plugin for Claude that appears in the Claude marketplace, made by the company Markifact. It brings paid advertising platforms into Claude. The listing names Google Ads, Meta Ads, TikTok Ads, LinkedIn Ads and Microsoft Ads, and it cites 50+ platforms.

Markifact positions the plugin as a consolidation. An MCP (Model Context Protocol) connection links Claude to an outside service, and an advertiser might otherwise use a separate Google Ads MCP, Meta Ads MCP and TikTok Ads MCP. The listing offers Ads by Markifact as one ads MCP in place of those three.

According to the listing, the work Markifact performs falls into three groups. It builds campaigns and ads. It manages budgets, bids, keywords and audiences. It also runs reports and audits for PPC (pay-per-click advertising) and for paid social across all of the supported platforms. One condition is attached to this work: every change waits for the user's approval.

The plugin includes a Markifact connection, which connects to api.markifact.com, together with two components called ads and getting-started.

In the marketplace, Ads by Markifact is filed under the Marketing and APIs categories. Its developer tier is Verified, the label for plugins that come from developers whose identity Anthropic has verified.